Seismic is a plugin listed in the Claude marketplace. Its listing describes it in one line: "Connect Claude to Seismic MCP for generative search". The plugin is therefore the link between Claude and Seismic MCP, and generative search is its stated use. The listing also calls it the Seismic MCP Connector for Claude and carries an "Add to Claude" link.